Routines in Claude Code are described, in the listing for a Code with Claude session on building a proactive agent workflow with Claude Code, as a way to turn Claude Code into "a proactive teammate." The session description gives a concrete picture of what that means: through a routine, Claude Code reads a developer's repository and opens a pull request (PR) before the developer has opened their laptop. The description also says that attendees will see one routine built end to end.